Hovering over a citation chip in a car-repair assistant should reveal which service manual it points to and how big that manual is. The chip carries only the ID that Claude returned at upload time, and the developer was about to add two new columns to the shop's database to hold name and size.

Claude's Files API can already answer from the ID alone. With the Claude API TypeScript SDK, `client.files.retrieveMetadata(fileId)` returns the metadata, meaning the descriptive fields, of exactly one file:

```typescript
const meta = await client.files.retrieveMetadata("file_011CNha8iCJcU1wXNR6q4V8w");
console.log(meta.filename, meta.size_bytes);
```

The tooltip shows `meta.filename` as its title and formats `meta.size_bytes` for display. This lookup fits whenever the ID is known and only the name or size is wanted. It requires `@anthropic-ai/sdk` 0.119.0 or later and no beta header, and it cannot be used on Amazon Bedrock or Google Vertex AI.